Staff at an architecture practice can't tell which entry in Claude Desktop's model picker they should choose, so Luis has been circulating a cheat sheet. He also maintains the LLM gateway that the app discovers its models from.

Claude Desktop on third-party (3P) can take that guidance from the gateway. On each model object in the `/v1/models` response, the optional `display_name` field supplies the picker label when the app can't derive one from the model ID. The optional `description` field puts a single line of text beneath the label.

```json
"display_name": "Drafting model",
"description": "Use for specifications and client letters"
```

`display_name` applies only where no label can be derived from the ID. Neither field has any effect if the app skips `/v1/models` because every `inferenceModels` entry is a full model ID.